Every Monday, someone at a music streaming service opens claude.ai and copies into a team note the repositories that Claude can change from Slack. A short Python script could do this instead.

Those repositories belong to a Claude Tag Bundle, which grants Claude GitHub access wherever it is attached in Slack. The Claude Tag API (beta, Claude Enterprise organizations only) reads them by the Bundle's `capp_` ID. With an Enterprise Admin API key that has `read:claude_tag` in `ANTHROPIC_API_KEY`, the Python SDK call is:

```python
client = anthropic.Anthropic()

result = client.beta.organization.claude_tag.bundles.repositories.retrieve(
    "capp_011CZkZjLP1cWxj5EtMmdgbq"
)

for repository in result.repositories:
    print(repository)
```

The loop prints the write access list. No second call is needed for the read-only list, since one request returns both, and `result.read_only_repositories` holds it.